A weather-station reporting agent in C# has a setup file covering the agent's shell tool and the packages in its environment. Most missing names after the upgrade were fixed by deleting a line, but the developer set these two optional labels on purpose and would like to keep them.

They can stay under new names. Claude's C# SDK v13, for API version `2026-10-21`, removed single-member enums only from required properties. These two beta enums belong to optional properties, so they were renamed instead.

| SDK v12 name | SDK v13 name |
| --- | --- |
| `BetaPackagesType` | `Anthropic.Models.Beta.Environments.Type` |
| `BetaManagedAgentsBashToolConfigParamsType` | `Anthropic.Models.Beta.Agents.Type` |

Both new enums are called `Type`, and the namespace tells them apart: `Environments` for the packages enum, `Agents` for the bash tool configuration enum.